A car-rental desk assistant returns saved notes to Claude in a layout its developer improvised: a comma-separated list of names for folders, bare text for files. She would like to follow a known layout.

Anthropic's worked example for the Claude memory tool supplies one. The result for `view /memories` lists entries up to 2 levels deep, leaves out hidden items and `node_modules`, and puts a size, a tab and a path on each line:

```json
"Here're the files and directories up to 2 levels deep in /memories, excluding hidden items and node_modules:\n4.0K\t/memories\n1.5K\t/memories/customer_service_guidelines.xml\n2.0K\t/memories/refund_policies.xml"
```

A file view opens with "Here's the content of", the path and "with line numbers:". Each following line carries its number and a tab:

```json
"Here's the content of /memories/customer_service_guidelines.xml with line numbers:\n     1\t<guidelines>\n     2\t<addressing_customers>\n..."
```

Either string goes in the `content` field of the `tool_result` block that her application returns.